**Say I answer Claude's clarifying questions but ignore the draft-or-packet choice. Am I correct that k12-lesson-plan-creation just builds the full thing?**

Correct. The full packet, meaning the lesson plan and student materials as editable, printable documents, is the default in Anthropic's k12-lesson-plan-creation skill. A draft is produced only when the teacher's reply picks the draft option or asks to see the draft. Any other reply, including one that never mentions the choice, leads Claude to run Step 2 (grounding in standards) and Step 3 (building the lesson) and then go straight to Step 5 (Output), where the documents are made.